**Deliberate and accidental rewrites of conversation history**

A conversation with a Claude model that has preserved thinking is best treated as append-only, because changing earlier content can invalidate the `thinking` blocks after it and make a Claude API request fail the prefix check with a 400 error. History still gets rewritten in practice, for three kinds of reason.

The first is length. With on-demand compaction the API produces the summary and returns it as a compaction block. The application places that block at the start of `messages` and drops the messages it covers; recent turns retain their thinking as long as the feature's conditions for kept thinking are met. An application that summarizes with its own code, or truncates with no summary at all, has to strip the thinking from the turns it keeps or send `"drop_block"`. Since the kept turns' thinking is invalidated afresh at each cut, a few large cuts serve better than many small ones. When the bulk consists of old tool results, context editing is the tool for clearing them.

The second is deletion. A secret or personal data that must be erased takes priority over valid thinking. The text is removed wherever a message or summary contains it, and all `thinking` and `redacted_thinking` blocks following its first appearance are deleted, which means every one of them if the text was in `system` or `tools`. A compaction block that captured the text is discarded, and the application starts from a summary it wrote itself.

The third is unintended. A serializer may drop block types it does not know, or reorder, merge or split the blocks in assistant turns. Each of these alters what came before every later block, even though nobody meant to edit anything.